**I'm writing error handling around the call that retrieves a Message Batch from the Claude API. Any endpoint-specific error codes to catch, and where do they show up?**

Two codes are listed for Retrieve a Message Batch (`GET /v1/messages/batches/{message_batch_id}`):

- `claude_code_key_creator_not_member`, with HTTP status 400
- `organization_on_hold`, with HTTP status 400

Since both arrive as a 400, the status alone won't tell you which one you got. Read the response body instead, where the code is the value of `error.details.error_code`. Your handler should not treat those two as the only possible failures, because any method of the Claude API, this one included, can also return the general HTTP errors.